**Why a working MCP server can show as `pending`**

A Claude Agent SDK application may see `pending` for an MCP (Model Context Protocol) server whose tools Claude goes on to use later in the session. The two observations are consistent, because the status came from a snapshot. Claude Code records each server's state at the instant it sends the init message, and background connections can finish afterward. Setting `MCP_CONNECTION_NONBLOCKING` to `0`, or `alwaysLoad: true` on a server's config, makes startup wait before that init message goes out.